**Q: I get least agency in theory. What does it look like when applied to actual agent tools?**

Least agency, a term coined by OWASP, extends least privilege to agentic applications by restricting what each agent tool can do, how often, and where. Anthropic's Zero Trust for AI agents guide shows it in practice with three examples:

- A database tool gets read-only queries.
- An email summarizer gets no send or delete rights.
- An API gets minimal CRUD (create, read, update, delete) operations.

Each example narrows the operations available to one particular tool.